Detaching upstream MCP servers is the second step in responding to a suspected MCP tunnel breach on Claude Platform (research preview), right after stopping the tunnel stack. Upstream servers are the MCP servers behind the tunnel. Detaching them involves two actions: remove them from any Managed Agent sessions that use them, and stop passing their URLs in the `mcp_servers` block of Messages API requests.